Requests from a grant-writing assistant did not get any shorter after Claude produced a summary. The developer had appended the summary to the end of the history and left all forty earlier messages in front of it.

With on-demand compaction (Claude API beta, header `compact-2026-09-04`), the returned `compaction` block is a replacement. The app removes the summarized messages, puts the block at the start of `messages`, and adds the next user turn behind it:

```json
"messages": [
  {"role": "assistant", "content": [
    {"type": "compaction", "content": "Summary of the conversation: ...", "signature": "EuYBCkQY..."}
  ]},
  {"role": "user", "content": "Draft the budget section."}
]
```

Claude gets the summary in the position those forty messages held. The block must stay exactly as returned, and this request needs the beta header too.